`CLAUDE_CODE_SUBPROCESS_ENV_SCRUB` and `CLAUDE_CODE_SCRIPT_CAPS` are two Claude Code environment variables covered by version 2.1.98 (April 9, 2026). When the first was set, Claude Code on Linux sandboxed its subprocesses with PID (process ID) namespace isolation, a capability added in that version. The second variable was new in 2.1.98 and limited the number of script invocations per session.